A ski resort's back end mixes Go, Java, Rust and PHP, and each service needs a "run without a limit" action for the snow-report agent. The developers are unsure how each language sends an explicit null for the spending cap.

On Claude Managed Agents (beta), a session update that passes `"budget": null` removes the cap. These four SDKs each express it differently:

- Go: `Budget: param.NullStruct[anthropic.BetaManagedAgentsBudgetLimitParam]()`
- Java: `.budget(Optional.empty())`
- Rust: `.budget(Nullable::Null)`
- PHP: `requestOptions: ['extraBodyParams' => ['budget' => null]]`

All four have the same effect: work that the budget paused resumes, and the `session.updated` event shows `budget` as `null`. Removal is one-way in every language, because a session that has lost its budget cannot get a new one. A service that still wants a cap should send a new `max_list_cost` instead.